One agent can work on behalf of the customer, and another can work on behalf of the store. Anthropic calls the customer's agent a shopping agent and the store's agent a merchant agent. These are the two kinds of agent covered by the blueprint for building commerce agents with Claude, a working reference that Anthropic announced in its changelog on Sep 2, 2026.